An insurance brokerage's document helper mostly pulls text out of PDFs, yet its instructions also carry pages of form-filling rules and method listings that rarely matter. An Agent Skill, a directory of instructions built around a `SKILL.md` file, can use the "high-level guide with references" pattern for this. `SKILL.md` keeps only the YAML frontmatter (the `name` and `description` fields), a brief quick start, and links to detail files:

````markdown
---
name: pdf-processing
description: Extracts text and tables from PDF files, fills forms, and merges documents. Use when working with PDF files or when the user mentions PDFs, forms, or document extraction.
---

# PDF Processing

## Quick start

Extract text with pdfplumber:
```python
import pdfplumber
with pdfplumber.open("file.pdf") as pdf:
    text = pdf.pages[0].extract_text()
```

## Advanced features

**Form filling**: See [FORMS.md](FORMS.md) for complete guide
**API reference**: See [REFERENCE.md](REFERENCE.md) for all methods
**Examples**: See [EXAMPLES.md](EXAMPLES.md) for common patterns
````

Claude opens `FORMS.md`, `REFERENCE.md` or `EXAMPLES.md` only when a task calls for it. A plain extraction request can be served from the quick start, while a request to complete an application form leads Claude to `FORMS.md`.